Marking a `tool_result` as `failed` changes what Claude knows about an async tool call on the Claude Messages API, and nothing more. An async call is a slow custom tool call that the application first answered with `status: "running"` and finishes later. After reading the `failed` block, Claude treats the call as ended. The build, test run or remote job that the call launched is untouched and continues until the application's own code stops it.

```json
{
  "type": "tool_result",
  "tool_use_id": "toolu_01",
  "content": "Job 12. This tool call was stopped before it finished. Its outcome is unknown.",
  "status": "failed"
}
```